A battlecard library is a collection of competitive reference sheets for sales teams, one per rival company, and Claude can build one from CRM deal notes. Claude reads through hundreds of notes and identifies the recurring themes in minutes. It then produces a competitive dashboard that covers multiple competitors, with an individual battlecard for each. Every card holds specific talk tracks (wording that a rep can use on a call), objection handling scripts and positioning strategies. The user adds strategic insight and refinement, and the finished cards live in one spot.